Tobias, a computer science student, is sketching a diagram of the command-line chatbot from Claude Academy's course "Building with the Claude API". He is stuck on where to draw the line: which part talks to the person typing, and which part touches the files?

The project splits this work across two main components built on the Model Context Protocol (MCP). The MCP client handles user interactions, which is the user's side of the conversation. The custom MCP server manages document operations. Communication between them runs both ways, so Tobias should draw a two-headed arrow between the client box and the server box. Taking a typed question belongs on the client side of his diagram, while reading or updating a document belongs on the server side.